# Design note: a single-process webhook channel for Claude Code

**Purpose.** CI and monitoring systems should be able to push events into a Claude Code session. The mechanism is a channel, a research-preview feature in which an MCP server delivers outside events to Claude. This design uses TypeScript on Bun.

**Topology.** The server bridges the external systems and the session. It runs on the machine where Claude Code runs, Claude Code starts it as a subprocess, and the two talk over stdio. On the outward side, it follows the webhook pattern: it listens on a local HTTP port, accepts POSTs from external systems, and pushes each payload to Claude.

**One process.** The HTTP listener forwards a payload by calling `mcp.notification()`, where `mcp` is the MCP server object. Since the listener needs that instance, it runs in the same process as the MCP server. A larger project can still split the code into separate modules.

**Network exposure.** The `Bun.serve` listener uses port 8788, though any open port works. Three controls decide what gets through:

| Control | Effect |
|---|---|
| Bind to hostname `127.0.0.1` | Blocks other machines |
| `Host` isn't `localhost` or `127.0.0.1`, or an `Origin` header is present | Returns 403 |
| Method isn't POST | Returns 405 |

The header checks exist because binding to `127.0.0.1` doesn't stop a web page on the same machine from reaching the port. The `Host` check catches DNS rebinding, and the `Origin` check catches POSTs and cross-site reads sent by a browser.

**Dependencies.** The project installs two packages with `bun add @modelcontextprotocol/sdk zod`. The MCP SDK is required. The `zod` package is there because the examples for permission relay, the option that forwards tool approval prompts to a remote channel, import it directly.